A developer building a support agent on Claude Managed Agents lists the company's main domain as a permitted host and assumes that the help site on a subdomain comes along with it. The cloud environment uses `limited` networking with this `allowed_hosts` value:

```json
["example.com"]
```

Fetches from `docs.example.com` return a `url_not_allowed` error result. If `docs.example.com` is placed in an enabled web tool's `allowed_domains`, creating the session fails with a 400 error.

The reason is the matching rule. An `allowed_hosts` entry matches one exact host unless it starts with `*.`, so `docs.example.com` is not within the list above. Naming the subdomain solves it:

```json
["example.com", "docs.example.com"]
```

An entry beginning with `*.`, such as `*.example.com`, is the form that is not limited to one exact host.